**Q: I'm shaving tokens off a high-volume Claude computer use agent. Is the toolset definition all-or-nothing, and how would I confirm any savings?**

It can be reduced. `computer_toolset_20260801` adds about 4,500 input tokens to a request with its default member tools, and turning off the `zoom` member through `configs` removes about 410 of them. Across 10,000 requests, that comes to roughly 4.1 million fewer input tokens.

There are two ways to check the effect. Before sending anything, run the request through the token counting endpoint, with and without `zoom`, to get an estimate. After a real call, read `usage` in the response, which reports the exact count for that request. The 410 figure is approximate, so rely on `usage` for the true number.